Adopting another Claude Managed Agents (beta) feature rarely means learning another beta header. Session Threads, Session Resources, Events, Outcomes and Multiagent are enabled by the same value as Agents, Environments and Sessions, and so are Vaults, Credentials and Deployments. For all eleven, that value is `managed-agents-2026-04-01`. Memory Stores is the feature that breaks the pattern, since its endpoints use `agent-memory-2026-07-22`.